`review_level`, an optional field of the `claude_code_review_config_updated` activity in the Claude Compliance API, reports the level now set for an organization's Claude Code Review runs. Its values are "low" (Quick), "medium" (Standard) and "high" (Deep). Any repository that has no level of its own uses this organization level. If the organization has not set one, the field is absent and the default level, Standard, applies.